A developer building a code-review helper wants the agent to reach GitHub's MCP server, and has been wondering whether each engineer's token must be pasted into the agent definition. In Claude Managed Agents (beta, under `client.beta()` in the Anthropic Java SDK), credentials live in a vault instead. The agent declares only the MCP server's name and URL, with no auth. A session then attaches one or more vaults holding credentials for those server URLs.

```java
// On the agent builder: name and URL only
.addMcpServer(BetaManagedAgentsUrlMcpServerParams.builder()
    .name("github")
    .url("https://api.githubcopilot.com/mcp/")
    .build())

// On the session: attach the vault
var session = client.beta().sessions().create(SessionCreateParams.builder()
    .agent(agent.id())
    .environmentId(environment.id())
    .addVaultId(vault.id())
    .build());
```

Because the vault is chosen with `addVaultId` when the session is created, the helper can keep one agent and pass each engineer's vault ID per session.